# Troubleshooting: MCP resource reading in a Python CLI application

This entry covers a Python command-line application whose Model Context Protocol (MCP) client reads resources, meaning data that an MCP server exposes for inclusion in prompts to Claude.

**Establish the expected behavior first.** Type a question such as "What's in the @report.pdf document?" into the CLI. A working system does four things:

1. It shows the available resources in an autocomplete list.
2. It lets you select one of them.
3. It fetches the content of that resource automatically.
4. It includes the content in the prompt to Claude.

Note which of these steps fails before looking at the client's `read_resource` function.

**Symptom: a JSON resource arrives as a string.** Resources do not all return the same type of content, and the client has to pick a parsing strategy for each one. The hint is the MIME type, available as `resource.mimeType`. Confirm that the function contains this branch:

```python
if isinstance(resource, types.TextResourceContents):
    if resource.mimeType == "application/json":
        return json.loads(resource.text)

    return resource.text
```

With it in place, content marked `application/json` is decoded into Python objects, while plain text comes back as a string. Text content carrying any other MIME type skips `json.loads`, so check the value the server actually reports.

**Symptom: `json` or `AnyUrl` is undefined.** The client file is missing an import. It needs both of these lines:

```python
import json
from pydantic import AnyUrl
```

The first supports parsing of JSON responses. The second provides proper type handling for the URI, which is passed as `self.session().read_resource(AnyUrl(uri))`.